**Design note: reading the timestamps on RBAC Group summaries**

An internal dashboard will show which RBAC (role-based access control) Groups have Claude Code managed settings. Its data comes from `GET /v1/organizations/claude_code/managed_settings/rbac_groups` in the Claude Code Managed Settings API, which is in beta and restricted to Claude Enterprise organizations. Each summary in the response has two RFC 3339 timestamps, and neither means quite what its name suggests.

**`created_at` describes a document.** It records when the settings document that the group uses was first stored. That moment can come before the group received its settings. The value is also not fixed, because it changes if the group gets a different document. The dashboard will label the column "Settings document first stored" and will not present it as the date when the group was configured.

**`updated_at` covers two kinds of change.** It moves when the group's settings change, and it also moves when the group's position in the precedence order changes. Position changes any time the number of groups ahead of this one changes. A new `updated_at` therefore does not prove that anyone edited the group's settings. The column label will be "Settings or position last changed".

**Consequence for change alerts.** The summary holds only `type`, `rbac_group_id`, `rbac_group_status` and the two timestamps, without the settings content. This endpoint cannot show what was edited. Alerts built on it will say that a group's settings or position changed and will not describe a specific edit.

**Key for stored rows.** Rows will be keyed on `rbac_group_id`, which carries the prefix `rbac_group_`, since both timestamps can change.